**Problem set: pricing the Claude API code execution tool**

The code execution tool runs Claude's Bash commands and file operations in a sandboxed container. Work each problem before reading its solution.

**1.** An organization uses 1,950 container hours in a month. None of its requests contain a web tool. What is the execution charge?

*Solution.* Each organization gets 1,550 free hours per month, which leaves 400 hours. At $0.05 USD per hour, per container, the charge is $20. Token costs are additional, because execution time is tracked separately from them.

**2.** A research feature includes `web_fetch_20260209` in every request, and Claude runs code in most of them. What does that code cost?

*Solution.* Nothing beyond standard input and output tokens. The same holds with `web_search_20260209`, or with a later version of either tool.

**3.** With no web tool present, a script finishes in 20 seconds. How much execution time counts?

*Solution.* Five minutes, since execution time has a 5-minute minimum.

**4.** A request without web search or web fetch includes a CSV file and the code execution tool. Claude replies in text and never calls the tool. Is execution time billed?

*Solution.* Yes. Files in the request are preloaded onto the container, so time is billed whether or not the tool is called.

**5.** The team in problem 1 moves the same work to the Messages Batches API. Is the tool accepted there, and does the price of its calls change?

*Solution.* Batch requests can include the tool. Its calls are priced identically to those in regular Messages API requests.